A C# developer on Windows, with no WSL, has a command window open and wants to install Claude Code. He has found two different commands and cannot tell which one belongs in the window in front of him.

The prompt answers the question. PowerShell shows `PS C:\`, while CMD shows `C:\` without the `PS`. Claude Code's native install has one command for each shell.

In PowerShell:

```powershell
irm https://claude.ai/install.ps1 | iex
```

In CMD:

```batch
curl -fsSL https://claude.ai/install.cmd -o install.cmd && install.cmd && del install.cmd
```

His prompt begins with `PS`, so he runs the `irm` line. A coworker whose prompt lacks those two letters is in CMD and would run the `curl` line. Either way, `claude --version` in a new terminal window confirms the result.